An auction house describes lots with Claude in three ways: appraisers send live requests with details pasted in, a bulk job processes whole estates overnight, and scanned catalogues are uploaded once for reuse. Everything goes to `api.anthropic.com`, so the developer assumes that a look by Anthropic staff at any of it would be reported.

Access Transparency, which writes an `anthropic_access` event to the Compliance API Activity Feed for each human view of covered content, does not follow the hostname. On the Claude API it covers prompts, completions and data directly embedded in the API inputs, which describes the appraisers' live requests. The Message Batches API behind the overnight job and the Files API behind the uploads are not covered, just as zero data retention (ZDR) does not cover them.

An empty feed therefore tells the developer about the live requests only.